**Claude Code Review** is the check run that Claude Code's Code Review feature shows on a GitHub pull request, and it is the first place to look when troubleshooting a review. Its title reports how far the review got. Two titles mean the work is still ahead or under way: **Code review queued...** and **Code review in progress...** indicate that the review is waiting to start or is running. With either of them, the only step is to wait until the title changes.